**So much in ASM gets wrapped in nested documents, but my understanding is that the actual reading, like absorbance, stays at the measurement level. Correct?**

Correct. The Field Classification Guide in the instrument-data-to-allotrope skill, which ships with the bio-research plugin, says that measurement values such as absorbance or volume go directly on the Allotrope Simple Model (ASM) measurement document. They are not wrapped in a nested document. Nesting is for context: what was measured goes in the `sample document`, and how the instrument operated goes in the `device control aggregate document`. In this record the device details are nested while the volume is direct:

```json
{
  "measurement identifier": "TEST_001",
  "device control aggregate document": {
    "device control document": [{
      "device type": "liquid handler",
      "device identifier": "Pod1"
    }]
  },
  "aspiration volume": {"value": 26, "unit": "μL"}
}
```